The Coralogix plugin for Claude, according to its listing in the Claude marketplace, lets Claude work with a team's logs, metrics and traces. Users can then explore and debug issues through natural language. The listing names three activities this covers: running queries, inspecting incidents and alert details, and grounding answers in the data the team already relies on.